**The `archive` plugin source in Claude Code**

An `archive` plugin source in a marketplace's `marketplace.json` has Claude Code install a plugin from a zip file at `url`. The URL must use `https://`, and it can't point at a loopback, link-local, or cloud-metadata host. Inside the zip, the plugin root may be at the top level or one directory down. The download is also subject to size, timeout, redirect, and extraction limits.